Five long jobs run at once in the Model Context Protocol (MCP) host that Sofia builds. To work out which job an incoming question or notice belongs to, she guesses from the order of arrival, and sometimes guesses wrong.

SEP-1686 (Tasks, created 2025-10-20) replaces guessing with a label. A task is the tracked execution state of a request, identified by a task ID. All requests, notifications and responses related to a task must carry the `modelcontextprotocol.io/related-task` key in `_meta`, set to an object whose `taskId` matches that task:

```json
"_meta": {
  "modelcontextprotocol.io/related-task": {
    "taskId": "abc123-def456-ghi789"
  }
}
```

For example, an elicitation that a task-augmented tool call depends on must share the ID of that tool call's task. Sofia can route each message by `taskId`.

SEP-1686 is a historical record of the experimental feature in the `2025-11-25` specification. In the draft specification, tasks belong to the `io.modelcontextprotocol/tasks` extension (SEP-2663).